Luis is refactoring a repository where three scripts edit the same recruiting agent: one calls Anthropic directly, one goes through AWS and one through Google Cloud. Each keeps its own copy of the header list, and he suspects that cloud routes need different version strings.

For Update Agent in Managed Agents, three headers are identical in the requests for the direct Claude API, Claude Platform on AWS and Google Cloud (Anthropic managed):

```bash
-H 'Content-Type: application/json' \
-H 'anthropic-version: 2026-10-21' \
-H 'anthropic-beta: managed-agents-2026-04-01'
```

They declare the JSON content type, the API version and the Managed Agents beta. Luis moves this block into one shared file. The authentication lines remain in each script because they differ by platform, and so does the AWS-form `anthropic-workspace-id` header.